# Reference card: each request field on an on-demand compaction call

Sending `"compaction": {"type": "summarize"}` with the `compact-2026-09-04` beta header asks Claude for a summary of the conversation in place of a reply. This beta, on-demand compaction, treats familiar Messages fields differently from an ordinary turn.

| Field | Treatment on the compaction request |
|---|---|
| `model` | Must support on-demand compaction |
| System prompt | Same as the rest of the conversation |
| Tools | Same as the rest of the conversation |
| `max_tokens` | Large enough for thinking plus the summary |
| `context_management` | Omit |
| `stop_sequences` | Omit |
| `output_config.format` | Omit |
| `tool_choice` | Not type `any` or `tool` |

**Model.** The Models API reports support. Call it with the same beta header and read `capabilities.compaction`, which the C# and Go SDKs spell `Capabilities.Compaction`.

**System prompt and tools.** A difference here costs something on models with preserved thinking: the thinking in any kept turns becomes invalid.

**Token limit.** `max_tokens` (`maxTokens` in Java and PHP, `MaxTokens` in C# and Go) bounds everything the call generates, including thinking that comes before the summary. When the call reaches the limit, no summary comes back. Because summaries from Claude Opus 5.6 run long, 16,000 is the minimum to set on that model. At the `xhigh` or `max` effort level, the minimum for it rises to 64,000, and the response should be streamed.

**Omitted fields.** `context_management` and on-demand compaction can't share a request. The three output controls would have no effect on summarization, and the API rejects them. SDK names vary: `output_config.format` is `output_config.format_` in Ruby, `outputConfig.format` in Java and PHP, and `OutputConfig.Format` in C# and Go.